How much worse may the answers get? The maker of a birdwatching app faces this after a smaller Claude model returned species descriptions sooner, and nobody on the team had set a standard. For a Claude API latency change that can alter answers, the bar comes from the project's eval, its scored test set. The default is a result no worse than today's, within normal run-to-run noise. If the app's owner allows a quality drop, the floor is a number the owner gives. If the owner allows a drop but names no number, the floor is the eval's passing score, and each faster change is reported with its score and time beside today's so the owner can choose. With no eval at all, the change remains a proposal and its timings are labeled "quality not checked".